Staying connected to a tunneled MCP server in Claude Enterprise comes down to one entry in a space-separated list. Take `openid docs:read docs:write offline_access`, a sample of the scopes that Claude can ask for when a member signs in. The last entry, `offline_access`, is there so that members stay connected, and it belongs in the list if it appears in the authorization server's metadata. An Owner enters the list in **Requested scopes**, a field of the connector's **Tunnel OAuth configuration** setting.